**Is a custom skill write-once? I uploaded one with a mistake in it and I'm worried that I'm stuck with it.**

You aren't stuck. After a custom skill has been created in your workspace, it can be listed, retrieved, deleted, and versioned. That gives you two ways out of the mistake: version the skill with corrected content, or delete it. When an agent in Claude Managed Agents (beta) attaches the skill, the entry's `version` field determines whether it uses `latest` or a specific pinned version.

The guide "Managing custom skills" covers those four operations. If you need the exact fields that a creation request accepts and that its response returns, the Create Skill API reference defines the full request and response schemas.